**Q: If I ask `ant` for YAML on a list command, do I get something I can load in a parser? And can I get just bare strings, one per line?**

Both are possible with the `ant` CLI for the Claude API. With `--format yaml`, the items of a list are combined into one YAML list that a YAML parser can read. Streams work the same way, with the events forming that single list.

For bare values, add `--raw-output` and select a string with `--transform`, the flag that applies a GJSON path to the output. The selected strings then print as plain lines in place of the YAML list:

```bash
ant models list --format yaml
ant models list --format yaml --raw-output --transform id
```

The first command gives parseable YAML, and the second prints model IDs line by line.